**When an approved Claude Duet purchase stalls**

Sometimes a person may have to complete an order by hand, because certain sites are able to stop Claude Duet from paying. A business can likewise refuse or block checkout even though the person has already given approval. That approval is the Spend Request in Link, the Stripe wallet that Claude Duet pays with. Both cases are current limitations of the research preview, which serves US Pro and Max users with a US payment method.